Every plugin upload at a solar-panel installer began failing with `400` one morning, although the same files had been accepted the day before. The developer spent an hour rechecking the request.

The company's Claude Enterprise organization uses a customer-managed encryption key, meaning the organization's own key encrypts each plugin version's files. When the Plugins API answers `400` with `cmek_key_disabled` or `cmek_key_network_blocked` in `error.details.error_code`, that key is unavailable.

While it stays unavailable, archive downloads, plugin creates, version creates and served-version changes return one of those two codes. Reads and lists normally keep succeeding, but `display_name`, `description`, `manifest_version`, `release_notes` and `components` come back as `null`. Any of these requests can also return `503`. Restoring the key clears all of it, so the pipeline should alert whoever looks after the key.